Jonas, a researcher on a Claude subscription, has a Claude Code session that has grown past 200K tokens while he rebuilt an analysis pipeline. He is heading out for a while and dreads resuming with all that history being re-read at full price.

His subscription puts him on the one-hour prompt cache, which discounts re-reading old context until it expires after about an hour. On that cache, Claude Code can compact an idle session that holds about 200K tokens or more. Compacting means summarizing the history, so Jonas continues from a summary when he returns. This applies to the one-hour cache; API keys, cloud providers, and usage credits have a five-minute cache.

If he comes back to an unrelated job and doesn't need the pipeline history at all, a fresh session still costs less than continuing from the summary.